An esports league keeps media buckets in one AWS account and runs its Kubernetes cluster under another. Its match-review agent needs a place for uploaded scoreboard screenshots. For the Files API (in preview) on self-hosted Claude Managed Agents, an Amazon S3 bucket can be the file store, but it must be created in the same account as the server's identity. The server's workload identity then needs permission to get, put, delete and list objects, and also to abort multipart uploads.

In the server values file, `store` sits under `server.config.files`:

```yaml
server:
  config:
    files:
      store: {backend: s3, s3: {bucket: <bucket>, region: <region>}}
```

Both the bucket name and the region are filled in. The bucket should be private, hold nothing else, and have no rules that delete, archive or lock objects.